**Q: What are `fromMode` and `senderTaskId` on a peer origin, and why is `senderTaskId` missing on some messages? TypeScript Agent SDK.**

`fromMode` is the permission class of the session that sent the message, either `bypass` or `prompting`. Claude Code reads it in the receiving session when it applies the inbound controls. The field requires Agent SDK v0.3.234 or later.

`senderTaskId` is the sender's agent ID, and Claude Code sets it. It is absent for a cross-session peer, meaning another of your Claude Code sessions, so a message from one of those has no value there. A `peer` origin also covers in-process teammates and subagents.